**Q: How does Anthropic's clinical-trial-protocol skill decide a side effect is unexpected, and when does that trigger fast reporting?**

An adverse event is expected if it is listed in the Investigator's Brochure, the device labeling or IFU (instructions for use), Protocol Section 3.3 or FDA-approved labeling. It is unexpected if it is not listed, or if it shows greater severity, greater frequency or a different body system than listed, so a listed event can still be unexpected. An event that is unexpected, related and serious is a SUSAR, a Suspected Unexpected Serious Adverse Reaction. A SUSAR requires expedited reporting to the FDA and the IRB (institutional review board).